Resending a job's whole log each time is the wrong way to keep Claude informed on the Claude Messages API. Each interim report should say that the work is still running and add only output Claude hasn't been sent, with the job ID as the one item carried over. Once `FAILED test_login` has gone out for job 12, the next report names job 12 again and omits that line. These reports are the progress updates of async tools: late `tool_result` blocks with `status: "running"`.